Customer-managed encryption keys, Access Transparency and zero data retention are organization or workspace settings under which the MCP connector (beta) of the Claude Messages API may omit images from Model Context Protocol (MCP) tools. Two request-level conditions can do the same: turning on tool result clearing, and including a tool or MCP server that the API recognizes as a health or finance service. Sending `mcp-client-2026-11-21` doesn't rule these omissions out, and a `text` block replaces each omitted image.